**Delivery-time validation of MCP webhook URLs**

Delivery-time validation is a MUST in the Model Context Protocol Events extension (SEP-3415, created 2026-10-05, Final): the callback URL check happens when the server delivers, not only when the client subscribes. The server resolves the hostname, compares the resulting IP with the blocklist, and connects directly to that validated IP, sending the original hostname in the `Host` header and in TLS SNI. The address therefore cannot change between check and connection. The rule exists to stop DNS rebinding, where an attacker returns a public IP at subscribe time and a private one at delivery.